**To save on storage I'd like an extra lifecycle rule that ages out old objects in our EFS bucket. Harmless?**

It will break the checks. An Enterprise Frontier Safeguards (EFS) bucket that adds an expiry rule fails "Test setup" or a later check, and so does one that is missing any of the required lifecycle rules. Keep the rules as the CloudFormation template wrote them.

The restriction covers more than lifecycle. Once the stack is deployed, don't edit the bucket configuration, the bucket policy, the KMS key's policy, the IAM roles or the roles' policies. The one exception is setting `ReviewExpiryDays`, the parameter that controls how many days review files are kept before they expire.